Andre cloned his team's repository and opened Claude Code in an interactive terminal session. A prompt asked about a server, he declined without reading it, and now the database tools his colleagues use are missing.

The prompt was an MCP approval. In an interactive terminal session, project-scoped MCP servers defined in `.mcp.json` can require a one-time approval. Because Andre rejected the server, he has to clear that choice from his terminal:

```
claude mcp reset-project-choices
```

He then restarts Claude Code and approves the server.

A simpler case exists for someone who never rejected it. If `/mcp`, the command that lists servers and their connection status, shows the server as pending approval, restarting Claude Code and approving the server when asked is enough.